**Q: What are the usual ways reviewers end up judging a research project by the wrong yardstick?**

Phase 6, "Avoiding Metric Mismatch," of the Optimization Function Selection reference lists four common ones. That reference is part of the scientific-problem-selection skill in Anthropic's bio-research plugin.

1. Basic science gets judged by technology metrics, as when reviewers ask how widely fundamental biology will be used.
2. Technology gets judged by basic science metrics, as when reviewers ask what a tool taught us about biology.
3. Within-category confusion arises when reviewers think a project must score on both of its framework's axes rather than either one.
4. Time horizon mismatch arises when reviewers want immediate impact from long-term fundamental research.